Knowing that a prompt is flawed and knowing what the flaw costs are two separate pieces of information. For a Claude-powered app going through a cost-reduction search, the second comes only from measuring runs, and the prompt should not be presumed to be the seat of the cost beforehand. The first comes from reviewing the prompt for defects, which is the job of the prompt audit at Step 1 of the search.